**Q: Does making 3D models in Claude eat into my limits, or is it separate because it's a beta?**

It isn't separate. Claude 3D Builds, the artifact type for designing physical objects, is in beta on Pro, Max, and Ultra plans, and what you do with it counts toward your plan's usage limits. It is also heavier than ordinary conversation: a design uses more of your limits than a typical chat does. If you plan to create several designs, expect them to draw down your usage faster than the same number of regular chats would.